**Q: I'm writing Go code that checks an environment for self-hosted work and then acks it. Which Anthropic SDK calls do that?**

Use `Poll` and `Ack` under `client.Beta.Environments.Work`, in the beta namespace of the Anthropic Go SDK. `Poll` takes the environment ID and sends GET /v1/environments/{environment_id}/work/poll. `Ack` takes the work ID and sends POST /v1/environments/{environment_id}/work/{work_id}/ack.

```go
// pollParams is an anthropic.BetaEnvironmentWorkPollParams
work, err := client.Beta.Environments.Work.Poll(ctx, environmentID, pollParams)

// ackParams is an anthropic.BetaEnvironmentWorkAckParams
acked, err := client.Beta.Environments.Work.Ack(ctx, workID, ackParams)
```

Both return `*anthropic.BetaSelfHostedWork` and an `error`. Watch the second argument, because it changes from `environmentID` in `Poll` to `workID` in `Ack`.